A treasury analyst has parked spare funds in two instruments, one with a two-month original term and one with a six-month original term, and needs to know which counts alongside money in the bank. The financial-statements skill in Anthropic's knowledge-work-plugins finance plugin gives a definition in its cash flow statement notes under ASC 230 / IAS 7: cash equivalents are "short-term, highly liquid investments with original maturities of 3 months or less." The test refers to original maturity. The two-month instrument meets the maturity limit, provided it is also highly liquid, while the six-month one exceeds 3 months and falls outside the definition. In the skill's balance sheet format, cash and cash equivalents and short-term investments are separate current asset lines. The skill asks that qualified financial professionals review statements before use.